Suppose a script running in a Claude Managed Agents cloud sandbox with `limited` networking (beta header `managed-agents-2026-04-01`) tries to fetch a file through the Claude API and fails with an error that explains nothing. Hunting for a lost file may be wasted effort. If the script's API key belongs to another organization, that ownership is the thing to act on, and the remedy is to make the call from outside the sandbox. Uploads fail the same way. The error in both directions is a 404 whose message leaves the reason unstated.